**Reading a `hillclimb` verdict, clause by clause**

The `hillclimb` command in the Claude API skill searches for a better configuration by testing changes to the model, the effort level or the prompt against an evaluation set. Nothing is spent until it has asked its four questions, shown a plan and received approval. The text below is part of a status line from Anthropic's search on tau2-bench retail (September 6, 2026, prompt caching on). The round lowered Claude Opus 5 from its default effort to `low`.

```text
two runs held-out 42 and 46, mean 44.0 >= floor 43; cost mean $0.1187 <= gate $0.1208; mechanism confirmed (output tokens -34% with calls flat)
```

- **`held-out 42 and 46`** gives the tasks passed in each run, out of 57 that the search never read.
- **`floor 43`** is the lowest acceptable score. It comes from a 2-point band under the starting 76.0%, rounded up to whole tasks.
- **`cost mean $0.1187`** is 17% under the starting $0.142 USD per task.
- **`mechanism confirmed`** is the second test. A moved number is not enough, because the predicted cause must also appear in the usage data. Here output tokens fell 34% while the call count held steady.

The pass rate did not suffer: 77.2% on these two runs and 77.8% on a later three-run confirmation.

Every round works this way, with one proposed change and a run of the full set. Three empty rounds in a row end the search, and the winner is rerun fresh. That confirmation can be less flattering than the round verdicts. This search finished on Claude Sonnet 5 at `low` with one cost-neutral prompt edit, at $0.055 USD per task (61% cheaper) and 74.3% passed. The result was inside the band by only 0.14 of a task and under the registered floor of 43.